**Session records in Claude Managed Agents**

Claude Managed Agents, Anthropic's suite of APIs for building and deploying autonomous agents, keeps a record of every step an agent took, including the tool calls it made and what came back. The record exports over OpenTelemetry. Teams can therefore send it to the monitoring tools they already use and review agent activity alongside the rest of their systems.